**A device that hasn't loaded the new source can still lose its plugins**

After a plugin marketplace (a catalog of Claude plugins) moves to a new source, some devices running Claude Desktop on 3P may not have loaded that source yet. Such a device removes the old marketplace and uninstalls its plugins if the new configuration entry has no `expectedName`. For that reason, an administrator who moved the marketplace, with all devices on Claude Desktop 3.6556.1 or later, keeps `expectedName` set on the new entry in `allowedPluginMarketplaces` and doesn't delete it when the move appears finished.